For AI and assistance flows, the `zoom-general` skill in the partner-built Zoom plugin (anthropics/knowledge-work-plugins) indexes five guides. "AI Companion Integration" connects Zoom AI Companion capabilities into an app workflow. "AI Integration" adds summarization, transcription, or assistant logic using Zoom data surfaces. "Team Chat LLM Bot" builds a Team Chat bot with LLM-powered responses. "Customer Support Cobrowsing" implements customer-agent collaborative browsing support flows, and "Form Completion Assistant" builds guided flows for form filling and completion assistance.